**`drop_block_probe.py` status values and how CI reads them**

`drop_block_probe.py`, a Python replay tool for preserved thinking on the Claude API (thinking blocks bound to their conversation, on models such as Claude Mythos 5.1), reports its result through three exit codes. Code 0 means no break, code 1 means a conversation was inconclusive, and code 2 means at least one conversation broke. The numbers are not ordered by severity, so CI should react to any non-zero exit. Its companion `prefix_diff.py`, which compares consecutive requests, exits 1 on any mismatch or chain break.